Claude Fable 5.2 sometimes ends a turn before the work is finished when the task is long and has many steps. The early stop takes one of three forms: the model lists what remains, offers to continue, or halts at an ordinary obstacle. The effort level, which controls thinking depth, affects how often this occurs, and it is more frequent at `low` and `medium`. The behavior shows up without any code change, so check for it when carrying prompts over to Claude Fable 5.2.